**Asked for three lookups in one turn, got two `tool_use` blocks back, no exception anywhere. All my tools are strict. Is the Claude API dropping things?**

It can, and without an error. Strict tool use, enabled by putting `strict: true` on a tool definition, makes Claude's tool inputs follow your JSON Schema. An attempted call can still miss its schema, or it can name a client tool that your request doesn't include. On models later than Claude 5.5, the response may then contain fewer tool calls than you expected, and nothing is raised. If your logic depends on getting a particular set of calls, check which `tool_use` blocks actually arrived. In rare cases the response stops with `schema_enforcement_failed` instead; discard that response and run none of its calls.